**Q: I've got several single-cell datasets to clean up and honestly I just want something that runs without much fuss. Which part of the single-cell-rna-qc skill suits that?**

Use the complete pipeline, `scripts/qc_analysis.py`. The single-cell-rna-qc skill in Anthropic's Bio-Research plugin recommends that script in four situations: a standard quality control (QC) workflow with adjustable thresholds where all cells are filtered the same way, batch processing of multiple datasets, quick exploratory analysis, and when the user wants the "just works" solution. Your case matches two of them. The condition to note is uniform filtering; treating some cell types differently calls for the skill's modular functions in `qc_core.py` and `qc_plotting.py` instead.